# From template to working skill: habits for authoring Claude skills

A custom skill extends Claude with knowledge or a workflow particular to a person or an organization. At minimum it is a directory holding a `skill.md` file. The feature is part of the Free, Pro, Max, Ultra, Team and Enterprise plans and depends on code execution being enabled.

An author need not begin from an empty file. Anthropic's GitHub repository at https://github.com/anthropics/skills/tree/main/skills contains example skills that can be used as templates. Any skill you download should be reviewed before you enable it. The skills you write deserve similar care: API keys, passwords and other sensitive information should never be hardcoded, and external services should be reached through appropriate MCP (Model Context Protocol) connections.

The first version is best kept to basic instructions in Markdown, since complex scripts can follow later. Example inputs and outputs belong in `skill.md` because they show Claude what a successful result looks like. Testing happens after each significant change, not once at the end of a large build.

Claude's chat interface supports this cycle of small revisions. During iteration the skill files open beside the conversation, where you highlight a passage, click "Edit with Claude," and type what should change. If the skill spans several files, edit requests left across them can be sent together for Claude to apply in one pass.

Portability is a further consideration. Agent Skills is an open specification with guidelines at agentskills.io, and a skill that follows them can work across platforms that adopt the standard.